The fields `safeguards_storage` and `transcripts_storage`, used in the Admin API request that attaches a customer's bucket for Enterprise Frontier Safeguards (EFS), are renamed in four SDKs:

| Field | Java, PHP | C#, Go |
|---|---|---|
| `safeguards_storage` | `safeguardsStorage` | `SafeguardsStorage` |
| `transcripts_storage` | `transcriptsStorage` | `TranscriptsStorage` |

In a workspace already linked to a customer, both fields take the same bucket, whichever language sends the request.